Before each request, a grant-writing agent's loop runs a cleanup function that finds the previous "cite the funder's guidelines" reminder and deletes it, so that Claude Opus 5.6 won't see twenty stacked copies.

With turn-scoped system messages in the Claude Messages API, that function should be removed. Each reminder is a `role: "system"` message with `clear_at: "next_user_message"`, appended after the tool results. Every earlier copy is left exactly where it is in `messages`. The model sees only the copies that come after the last user message, and a message holding only `tool_result` blocks counts as a user message, so each new round clears the older reminders and they never pile up.

Cleared copies are resent verbatim. The feature is in beta, requires the `mid-conversation-system-clear-at-2026-08-21` header, and is offered on the same models and platforms as other mid-conversation system messages.